`bedrock-mantle` is the only Amazon Bedrock endpoint with the request described under "Check a model's effective mode and allowed modes" in AWS's data retention guide (https://docs.aws.amazon.com/bedrock/latest/userguide/data-retention.html). When setting up zero data retention (ZDR) for end customers, send that request for each model you use, and do so before changing the account's retention mode. Claude Fable is the exception: for an account or project serving it, leave the mode as is and contact your Anthropic account team.